`claude_file_...` and `claude_gen_file_...` are the two ID forms that a chat message's `generated_files` array can hold in the Claude Compliance API. They differ in where they can be sent:

- The generated-file endpoints, `/v1/compliance/apps/chats/generated-files/*`, accept both forms for content or metadata.
- The file endpoints, `/v1/compliance/apps/chats/files/*`, accept `claude_file_...` and reject `claude_gen_file_...` with a 400 `invalid_request_error`.